# Prompt injection and the defenses in Claude Code

Prompt injection is an attack in which someone inserts malicious text to override or manipulate an AI assistant's instructions. Claude Code has several safeguards against it.

The first is the permission system. In Manual mode, the permission mode in which Claude Code asks before editing files or executing commands, sensitive operations need your explicit approval.

The second concerns the network. In Manual mode, most tools that make network requests need approval by default. Commands such as `curl` and `wget` prompt you, and you have three responses: approve once, add an allow rule like `Bash(curl *)`, or stop Claude from running them by adding them to `permissions.deny`. Because a deny rule matches the command as written, enforcement that holds regardless of command text has to come from sandbox network isolation.

The third applies to web pages. For most fetches by the WebFetch tool, a separate model call reads the page, and Claude gets that call's answer in place of the raw page. This covers most fetches, not all of them.

These protections cut risk significantly, but no system is completely immune to every attack. Five practices are recommended when working with untrusted content:

1. Review suggested commands before you approve them.
2. Avoid piping untrusted content directly to Claude.
3. Verify proposed changes to critical files.
4. Run scripts and make tool calls in virtual machines (VMs), especially when external web services are involved.
5. Report suspicious behavior with `/feedback`.